**tools/browser.py path fixes of 10/6/25 (browser-use-demo)**

`browser_use_demo/tools/browser.py` in the browser-use-demo quickstart of anthropics/claude-quickstarts had two incorrect paths fixed on 10/6/25. The first located the directory of JavaScript utility files:

```python
# before
Path(__file__).parent / "browser_tool_utils"
# after
Path(__file__).parent.parent / "browser_tool_utils"
```

The second was the import path used for `KEY_MAP`:

```
before: .browser_tool_utils.browser_key_map
after:  ..browser_tool_utils.browser_key_map
```

Both corrections move the lookup one level up.